# Worked example: reading a Create Agent response

Suppose a request to `POST /v1/agents`, the Create Agent endpoint of the Claude API's Managed Agents beta, has returned status 200. Here is an excerpt of a sample agent object:

```json
{
  "id": "agent_011CZkYpogX7uDKUyvBTophP",
  "type": "agent",
  "archived_at": null,
  "created_at": "2026-03-15T10:00:00Z",
  "updated_at": "2026-03-15T10:00:00Z",
  "version": 1,
  "execution_identity": {"type": "service_account"},
  "mcp_servers": [
    {"name": "example-mcp", "type": "url", "url": "https://example-server.modelcontextprotocol.io/sse"}
  ],
  "tools": [
    {
      "configs": [],
      "default_config": {"enabled": true, "permission_policy": {"type": "always_ask"}},
      "type": "agent_toolset_20260401"
    }
  ]
}
```

Start with identity. The `type` says the object is an agent, and `id` identifies it. Both timestamps are present, and `archived_at` is null. A `version` of 1 is where every agent begins; modifying the agent increments the number.

Move on to `mcp_servers`, the list of MCP (Model Context Protocol) servers. An entry in the sample consists of three fields: a `name`, the `type` value `url`, and the server's `url`.

The `tools` array shows how the agent toolset comes back. Next to its `type`, `agent_toolset_20260401`, sit `configs`, an array of configurations for individual tools that is empty here, and `default_config`, the resolved default configuration for agent tools. In this sample, that default has `enabled` set to true and a permission policy of type `always_ask`.

Finally, `execution_identity` appears as `{"type": "service_account"}`. The full sample object holds several fields that the excerpt omits: `name`, `description`, `system`, `metadata`, `model`, `multiagent` and `skills`.